Signing a Business Associate Agreement (BAA) with Anthropic doesn't open a way around the health data rule on Claude Platform: accepting the terms grants access solely to organizations that process no protected health information (PHI). A BAA holder also finds the program currently unavailable on Claude Models on Google Cloud (Google managed) and Amazon Bedrock, and any organization with HIPAA readiness switched on is excluded. These limits belong to Enterprise Frontier Safeguards (EFS), Anthropic's beta program.